A program that branches on the exact text of an OpenAI error cannot count on seeing the same words from Claude. When the OpenAI SDK is pointed at the Claude API, an error arrives in a format that matches the OpenAI API, yet its detailed message is not equivalent. Anthropic's guidance for this OpenAI SDK compatibility layer is to limit error messages to logging and debugging, such as writing them to a log or reading them while tracing a failed request.